A workload of 250,000 items needs at least three batches on Claude Platform, and a move from the Start tier to Build or Scale doesn't reduce that number. Each of the three tiers stops at 100,000 items in one batch. In the Message Batches API rate limits, this value is the maximum batch requests per batch, with each item in a Message Batch counted as one batch request.